A token for an MCP (Model Context Protocol) server belongs in a vault credential and not in the server's URL, according to the docs of the Anthropic Terraform provider. The reason is Terraform state, which contains the MCP server URLs of each agent that Terraform reads. Agents that are listed through `anthropic_beta_agents` count among those, so their URLs are in state too.